A founder who registers an app for Claude account login and shares the link with the public right away will find that only the app's test users can get in. Other Claude users can sign in after the app is published and Anthropic reviews it. In signing in with Claude, a beta feature, the starting state that causes this is called testing.